**Checking a claim against the document's own words**

Verifying an answer means comparing what Claude said with what the document says. A Claude API response with citations enabled supplies both sides. Claude's phrasing of the claim sits in the `text` of a text block, and the supporting passage from the document is attached to that block's citation as `cited_text`. This Python loop over an `anthropic` SDK `response` from `client.messages.create` prints each pair:

```python
for content in response.content:
    if content.type == "text" and hasattr(content, "citations") and content.citations:
        print("Claim:", content.text)
        for citation in content.citations:
            print("Passage:", citation.cited_text)
```